A QA analyst has been handed a tidy, confident page of project instructions and asked whether it can be trusted. It reads well, but reading alone won't show whether it is true. The assessment process of the claude-md-improver skill includes a step for this: cross-referencing the CLAUDE.md file with the actual codebase. That step has three parts. The documented commands are run, either mentally or actually. Each referenced file is checked to see that it exists. The architecture descriptions are verified against the code. This check comes right after reading the file in full and before any criterion is scored. The skill is part of the CLAUDE.md Management plugin in the `anthropics/claude-plugins-official` repository.